VistaPrint, according to its plugin listing in the Claude marketplace, helps small businesses transform their ideas into custom printed products. The company says it does this through easy-to-use digital tools and expert design support. The range it describes runs "from custom t-shirts and storefront signs to premium packaging and marketing materials."